# Code review: settings in the right place for Claude Managed Agents

The pull request adds a research job built on Claude Managed Agents (beta). On every invocation it sends these two requests:

```
POST /v1/agents
POST /v1/sessions
```

**Comment 1: agent creation on the hot path.** The sequence is right, since a session needs an agent to exist first. The frequency is wrong. Creating an agent per run piles up orphaned agents and adds create latency. Move the first call into a setup script, store `agent.id` and `agent.version`, and have each run reference the stored agent:

```
agent: "agent_abc123"
```

When the prompt changes, call `POST /v1/agents/{id}`, which versions the agent, and do not create a new one.

**Comment 2: site restrictions written only in the prompt.** The description says the system prompt lists approved sites. Put them on the toolset `configs` entry for `web_search` and `web_fetch`, using `allowed_domains` or `blocked_domains`. That entry also takes `enabled` to toggle a tool, `user_location` for localized search and `max_content_tokens` to limit how much is fetched.

**Comment 3: no spending cap.** The description promises a fixed cost ceiling. Set `budget` at session create, with the amount in cents ("500" is $5). Handle the `budget_reached` pause, and remember that the session can resume once the budget is changed or removed.

**Comment 4: slow export tool.** The agent should keep answering messages during exports. That is `async_tools`, another session-create setting, and our client must respond to each call when its event comes in.

**Comment 5: your question on inference location.** Pinning where inference runs is done with `model.inference_geo` on the agent, with a per-session override available.